**Asking about the current conversation from a Claude Code mod**

Some mod tasks need a model that sees what Claude sees: the whole conversation up to now, the system prompt of the session, and project context such as CLAUDE.md, carried over as in the last request of the conversation. A Claude Code mod gets that by appending its own user message to the end and sending everything to the model the session already uses. One limit applies: the request lists Claude's tools, yet calling them isn't possible for the model. The mods API method that builds this request is `$.model.fork({ prompt })`, where `prompt` is the appended message.